An amateur astronomy club runs a question-answering bot, and a volunteer wants one preset per Claude family, each pointing at the top version number. Her first idea was to take one version number and paste it after every family name.

The families do not share a top version. Among current Claude models, the highest-numbered entry in each is:

| Family | Model | Alias |
|---|---|---|
| Fable | Claude Fable 5.2 | `claude-fable-5-2` |
| Mythos | Claude Mythos 5.2 | `claude-mythos-5-2` |
| Opus | Claude Opus 5.6 | `claude-opus-5-6` |
| Sonnet | Claude Sonnet 5.6 | `claude-sonnet-5-6` |
| Haiku | Claude Haiku 5.5 | `claude-haiku-5-5` |

The alias is the identifier sent to the Claude API, and it should be copied exactly, since constructed IDs cause errors. Claude Mythos 5.2 is for verified organizations only, so a club without verification keeps four presets. For up-to-date information later, `client.models.list()` in the Python SDK queries the Models API directly.